The `server.resources` block of the server values file controls how much CPU and memory a self-hosted Claude Managed Agents server has on Kubernetes. When dynamic workflows (beta) often approach 128 concurrent workflow agents, the default per-server maximum, set two values under it:

```text
server.resources
  requests.cpu     4 vCPUs
  limits.memory    8 GiB (9 GiB with the Files API)
```

CPU is set as a request and memory as a limit. Docker Compose deployments are handled another way, by sizing the host.